**Q: Quick status rundown for custom tools in Managed Agents self-hosted sandboxes, please: release stage, platforms, data retention.**

Serving custom tools from a Claude Managed Agents self-hosted sandbox is in beta on both the Claude API and Claude Platform on AWS. The beta header is `managed-agents-2026-04-01`.

On retention, the feature is not eligible for zero data retention (ZDR), with one exception: self-hosted Managed Agents under Legacy ZDR. Outside that arrangement, running the sandbox on your own infrastructure doesn't make it ZDR eligible. Sessions are stateful resources, which means their transcripts persist until you delete them.